The `/setup-zoom-oauth` skill, part of the partner-built Zoom plugin for Claude, is intended for two situations: when authentication is the blocker, and when auth choices will shape the entire Zoom integration. Its scope has five parts. These are app type selection, OAuth grant selection, scope planning, token exchange and refresh, and auth debugging together with environment assumptions.